**Migrating from `/v1/organizations/tunnels`**

Code that calls Anthropic's Admin API at the path below is using superseded endpoints, although they stay available for the length of a migration window.

```text
/v1/organizations/tunnels
```

Their successor is the Tunnels API. Anyone moving over should know that this replacement is a research preview: it needs the `anthropic-beta: mcp-tunnels-2026-06-22` header, and Anthropic may change it without offering a deprecation period.